"Add connectors from your terminal" is an entry in the claude.com changelog dated Dec 3, 2026. It announced that people on paid plans can add a remote MCP server to their claude.ai account as a connector, and that they can do this directly from the terminal in Claude Code. The entry is tagged with Plugins as its feature, CLI as its surface, and Engineering as its department. The command it describes is `claude mcp add --web`.